**My first Claude calls aren't traced, but later ones are. Why?**

*I lazy-load my OpenTelemetry setup halfway through a PHP script. I assumed the Anthropic PHP SDK would pick up earlier Claude API calls too once tracing was on.*

Check the order of your code. OpenTelemetry tracing with the Anthropic PHP SDK needs a tracer provider, the OpenTelemetry object that your spans are created through, and that provider must be registered before the first call you want traced. Move the registration ahead of any Claude API call that should appear in your traces:

```php
Sdk::builder()
    ->setTracerProvider($tracerProvider)
    ->setPropagator(TraceContextPropagator::getInstance())
    ->buildAndRegisterGlobal();

$client = new Client();
// Calls that should be traced come after this point.
```

Here `Sdk` is `OpenTelemetry\SDK\Sdk`, `Client` is `Anthropic\Client`, and `TraceContextPropagator` comes from `OpenTelemetry\API\Trace\Propagation`.